Accuracy on tariff-code lookups has stalled at a customs-brokerage tool, so its developer turned Claude Haiku 5.5 up to the highest setting. The API replied with a 400 error.

The request combined `max` effort with `thinking: {"type": "disabled"}`. Claude Haiku 5.5 rejects disabled thinking at both `xhigh` and `max`. Omitting `thinking` or asking for adaptive thinking clears the error, as in this Python call:

```python
response = client.messages.create(
    model="claude-haiku-5-5",
    max_tokens=16000,
    thinking={"type": "adaptive"},
    messages=[{"role": "user", "content": "Classify: heated ceramic pet bowl"}],
    output_config={"effort": "xhigh"},
)
```

Whether to stay up there is a separate decision. Effort controls how much the model thinks, and its top two levels are worth using on Claude Haiku 5.5 only where evals show a quality gain. At those levels, the developer should also compare performance, cost and speed with Claude Sonnet 5.6.